Batch processing on Claude Platform places no limit on model choice. The Message Batches API, which accepts groups of Messages requests and runs them asynchronously for 50 percent less than standard prices, works with every Claude model. Claude Opus 5.6 (`claude-opus-5-6`), Claude Sonnet 5.6 (`claude-sonnet-5-6`) and `claude-haiku-5-5` are all supported, as are earlier models such as `claude-sonnet-4-6` and `claude-opus-4-5-20251101`.